Once Step 6's closing chat line has explained that the analytics run only on a saved portfolio, a later request for them is informed consent to the save. The same goes for a later request for the comparison or a belated yes. At that point Claude is instructed to save, run the analytics and add them to the file it wrote earlier. Until the advisor reopens the matter, Claude does not repeat the question in that conversation. Anthropic's Claude for Financial Advisors plugin sets these terms in its portfolio-rebalance-review skill.